Inside a vineyard's codebase, the module that drives the harvest-tracking program is called "desktop", so the developer stamped that label on every outcome sent back to Claude. The API refuses each follow-up request.

With the computer use tool (`computer_toolset_20260801`) on the Claude API, the label has to be copied from the call. A model such as `claude-opus-5-6` marks each member `tool_use` block with `"toolset_name": "computer"`, and a result is rejected if it names a different toolset or omits the field.

A valid answer is one new `user` message containing a `tool_result` for every `tool_use` block in the turn, each tied to its call by `tool_use_id`:

```json
{
  "role": "user",
  "content": [
    {"type": "tool_result", "tool_use_id": "toolu_01HqCF3nJ4Vzr8sTkPZ2wxYA",
     "toolset_name": "computer", "content": [{"type": "text", "text": "OK"}]}
  ]
}
```

A turn with three calls gets three such blocks in that same message.